**Claude Messages API: the assistant turn has two `tool_use` blocks. What exact shape should my reply take?**

Send one user message whose `content` holds both results. Below, `tool_use_1` and `tool_use_2` stand for the blocks Claude produced, and `tool_result_1` and `tool_result_2` stand for your answers to them:

```json
[
  {"role": "assistant", "content": [tool_use_1, tool_use_2]},
  {"role": "user", "content": [tool_result_1, tool_result_2]}
]
```

Splitting the results across two user messages, one per result, is the wrong shape and reduces parallel tool use. Each `tool_result` is matched to its call by `tool_use_id`, and every `tool_result` block goes before any text content in that message. If you use async tools for slow custom tools, the single-message rule covers each call's first `tool_result` block, and later blocks of a running call go in later messages.